Ending a Zoom Video SDK for Web session for everybody is limited to the host, whereas simply exiting leaves the remaining participants in the session. One method covers both outcomes. Someone who wants to go while the others stay runs `await client.leave()`. A host who wants to close the session for all participants passes `true` to the same `leave` method:

```javascript
await client.leave(true);
```